Claude Opus 5.6 and Claude Sonnet 5.6 share a reliable knowledge cutoff of October 2026, meaning the date through which their knowledge is most extensive and reliable. Claude Fable 5.1, Claude Fable 5.2 and Claude Haiku 5.5 have June 2026. Thinking groups the five differently. Adaptive thinking, in which the model decides how much to think, is marked "always on" for Claude Fable 5.1, Claude Fable 5.2, Claude Opus 5.6 and Claude Sonnet 5.6. Claude Haiku 5.5 is marked adaptive, with no "always on" label.